**Q: One big reference file or several? Setting up data docs with the data-context-extractor skill.**

Several. The domain template in the data-context-extractor skill, which ships in Anthropic's Data Analyst plugin, suggests creating a separate file for each common data domain. A domain here is one business area of the data, documented with its tables, metrics and query patterns. The template names seven suggested files:

- `revenue.md`
- `users.md`
- `product.md`
- `growth.md`
- `sales.md`
- `marketing.md`
- `support.md`

These are presented as common domains to document, each in its own Markdown file.